A translator on Claude's Pro plan read in May 2025 that she could not yet connect her apps or run long investigations. A month later she checked whether her subscription had caught up.

It had. In an update dated June 3, 2025, Anthropic expanded availability for the features it had announced on May 1, 2025. Integrations, a way to connect apps and tools to Claude, and Research, in which Claude investigates sources and delivers a cited report, became available on the Pro, Max, Ultra, Team and Enterprise plans. At launch, Integrations and advanced Research had been in beta on Max, Team and Enterprise only. The same update made web search available globally on all Claude plans, whereas the May 1 announcement had covered paid plans.